Structured outputs need two checks before requests move to Claude Fable 5.2. The first concerns schema complexity limits, which are lower than on Claude Opus 5.6: Claude Fable 5.2 allows 20 strict tools where Claude Opus 5.6 allows 256, and exceeding a limit returns a 400 error. The second applies to organizations with customer-managed encryption keys (CMEK). There, Claude Opus 5.5 supports structured outputs and Claude Fable 5.2 doesn't. In such an organization, remove `strict: true` and `output_config.format` from the requests you move, and validate the output in your own code.